# Troubleshooting: A Managed Agents Workflow Run Seems Stuck

**Applies to:** Claude Managed Agents (beta, header `managed-agents-2026-04-01`). A workflow run is the background execution of a program that the agent wrote to run many agents.

**Symptom: `workflow_run.created` arrived, but `workflow_run.status_running` hasn't.**
The running event is sent when the run begins its work, and that can be a while after creation. A run that starts idle might receive `workflow_run.status_idle` first.

**Symptom: `workflow_run.status_idle` arrived with no explanation.**
The event reports that the run paused and doesn't say why. The session's budget is one cause: reaching it turns a running run idle. Raise or remove the budget to continue. Each resume after a budget pause sends a fresh `workflow_run.status_running`.

**Symptom: the budget was raised and the run still isn't moving.**
Check whether the session was interrupted. A budget change resumes a run unless an interrupt paused it too.

**Symptom: the status display looks wrong after an interrupt.**
Interrupts are reported less reliably than budget pauses. A pause after an interrupt might not send `workflow_run.status_idle`, and a resume after one might not send `workflow_run.status_running`. A display built only from those two events can show "running" for a paused run, or "idle" for one that is working again.

**Symptom: a paused run ended with `timeout_error`.**
Each run has a lifetime limit, which the agent can set when it starts the run. The clock keeps going during a pause, so a run left idle long enough can time out. Time that the run spends waiting on your client is charged to the same lifetime. Resolve budget pauses promptly and respond quickly when a run waits on your client.